Thinking produced by the first model is something a Claude fallback model usually can't read. The fallback model is the one that receives the request after a safety classifier has refused it on the original model. If Claude Opus 5.6 reasoned through part of a task before a refusal, design the app on the assumption that the model taking over won't have access to that reasoning.